**Q: I fixed a mistake by editing my original message to Claude Tag, but nothing changed. Should I post again in the channel?**

Editing a message you already sent has no effect on Claude Tag. Send the correction as a new reply in the same thread. Posting a fresh top-level message isn't the fix here, because every top-level message starts a new task for Claude.

That same rule is why separate tasks should go in different threads. Threads aren't completely independent, though: Claude's channel notes, the memory saved for that channel, apply to every thread in the channel.